**Managing service accounts from a script**

*Experienced with the Messages side, new to org admin. Where do service accounts get created and retired, and what credential do I need?*

Service accounts are an Admin API resource at `/v1/organizations/service_accounts`. (The Admin API manages your Anthropic organization and sends no messages.) In the Python SDK, `client.beta.organization.service_accounts` provides `create`, `list` and `archive`, and `archive` is how you retire one.

```python
for account in client.beta.organization.service_accounts.list():
    print(account)
```

The `ant` CLI commands are `ant beta:organization:service-accounts create`, `list` and `archive`. For credentials, this resource is OAuth-only: it requires an `org:admin` OAuth bearer token and rejects API keys, admin keys included. Export the token as `ANTHROPIC_AUTH_TOKEN` and leave `ANTHROPIC_API_KEY` unset, since the API key is used when both are present.